Mei is building a Slack-style notification for her team at a travel company: whenever a bot is taken out of a workspace, a message should say which bot and which workspace. She needs to know what comes back from the call.

The Claude API's Delete Service Account Workspace Member endpoint answers a successful DELETE with three fields:

```json
{
  "service_account_id": "service_account_id",
  "type": "service_account_workspace_member_deleted",
  "workspace_id": "workspace_id"
}
```

`type` is `"service_account_workspace_member_deleted"`. `service_account_id` is the tagged service account ID (`svac_...`) and `workspace_id` is the tagged workspace ID (`wrkspc_...`), both as named in the delete request. Mei words her message with care, because a 200 also comes back when the membership was already removed, or when the target is the implicit default-workspace membership, which persists.